Ask the account team first, and enable data retention second. This order applies to one particular Claude API failure, where missing model access and missing 30-day retention look the same to the caller. Enabling retention covers a workspace's requests to every model, so access is worth confirming before making that change. Other models that require retention report the retention problem with a 400 `invalid_request_error` that states it. The ambiguous case is a 404 `not_found_error` from a Claude Mythos model.